A hobbyist programmer has carried the same game idea around since school. It resurfaces every few years and then goes back in a drawer, and she wonders whether anyone has actually finished a project that old with help from AI.

One case comes from Anthropic's Code with Claude event, which listed a session about Manager 11. Manager 11 is a football management game. Rye Smith first dreamed it up as a teenager and kept returning to it for years. The session description says this went on "until Claude made it real."

That claim about Claude's role belongs to the session description, which presents the game as having gone from vision to shipped product. The detail that matches her situation is the timeline: a teenage idea, years of coming back to it, and then a finished game built with Claude.